**A teammate told me Claude Agent SDK session folders are always named after the working directory, but our setup has no such folder under `projects/`. What could change the name?**

Check whether `CLAUDE_CODE_PROJECT_DIR_NAME` is set beside `CLAUDE_CONFIG_DIR`. Normally Claude Code names the session directory by encoding the working directory, so `/Users/me/proj` becomes `-Users-me-proj`. When `CLAUDE_CODE_PROJECT_DIR_NAME` is set alongside `CLAUDE_CONFIG_DIR`, the session files are found under the name it specifies, inside `$CLAUDE_CONFIG_DIR/projects/`, in place of the encoded path.

This depends on your SDK version. It requires TypeScript Agent SDK v0.3.234 or later, or Python Agent SDK v0.2.140 or later.